**No executor configured: where does an async Claude stream run in Java?**

A thread that starts an asynchronous stream with the Anthropic Java SDK stays free for other work, even when the application has said nothing about executors. Streaming is moved off the current thread and onto threads that the client provides. Those threads come from a dedicated cached thread pool `Executor`, and each client has its own. The SDK uses a different pool only when you supply one, as an argument to `subscribe()` or with `streamHandlerExecutor` on the client builder.